**Q: From the MCP Inspector command line, how do I see what logins are saved, and how do I force a fresh one?**

The MCP Inspector CLI has a flag for each. `--list-stored-auth` shows the OAuth state on disk: it prints `{ oauthStatePath, storedServerUrls }` and exits without connecting. `--relogin` revokes and discards the stored auth for the server URL, then starts the login over.

```bash
mcp-inspector --cli --list-stored-auth

mcp-inspector --cli --transport http --server-url https://api.example/mcp \
  --relogin --method tools/list
```

`--relogin` works for HTTP/SSE only, and `--no-revoke` skips the revocation at the authorization server. The new interactive login needs a TTY on stdin or stderr, or `MCP_AUTO_OPEN_ENABLED=true`; otherwise the CLI fails fast with `auth_required`.